**`delta` in a `content_block_delta` event**

The `delta` object of a `content_block_delta` stream event in the beta Claude Messages API comes in six variants. A `text_delta` has the field `text`, an `input_json_delta` has `partial_json`, and a `citations_delta` has `citation`. A `thinking_delta` holds both `thinking` and `estimated_tokens`. There is also a signature delta, and a `compaction_delta` whose `content` and `encrypted_content` are each a string or null.

```json
{"type": "content_block_delta", "index": 0, "delta": {"type": "text_delta", "text": "Hello"}}
```